The spreadsheet looked convincing. A developer of a car repair troubleshooting assistant had copied Anthropic's Python example for comparing effort levels, run it unchanged with its question about splitting a monolith into microservices, and picked the row with the fewest tokens. Mechanics never ask about microservices, and nobody had opened a single reply.

Effort sets how many tokens Claude spends on a response, and the counts depend on the prompt and the model. An effort sweep on Claude Platform therefore needs two corrections here. First, the sample prompt gives way to real requests from the app:

```python
prompt = "Engine cranks but won't start after a battery swap. What should I check first?"
```

Second, the developer reads the answers produced at each level in addition to comparing token counts and time. Since runs vary, many such requests should be swept and their averages compared.